Claude Cowork, Anthropic's desktop agent, "meets work where it already lives," in the words of the company's April 29, 2026 article. Anthropic identifies three such places. The first is local files and folders, the second is connected apps, with Slack and Google Drive given as examples, and the third is the browser.